**Worked example: repairing a Chatbase agent's answers with Claude**

A support lead runs an AI chatbot on Chatbase and has connected Claude to the workspace through the official Chatbase MCP server, the connector that lets Claude call Chatbase tools. She types one of the example requests from the plugin's Claude marketplace listing:

"Find the questions my agent couldn't answer this week and turn the top ones into Q&A."

The request follows the server's workflow for fixing wrong answers. Claude can search and export conversations and call transcripts, and from them find the questions that the Chatbase agent could not answer. It can then add or edit knowledge sources, the material that the agent is trained on, which can be links, text or Q&A. Retraining the agent completes the job.

Six listed tools deal with knowledge sources:

```
chatbase_list_sources
chatbase_get_source
chatbase_get_sources_summary
chatbase_create_source
chatbase_update_source
chatbase_delete_source
```

Later a policy changes, and she uses a second example from the listing: "Our return window is now 45 days, not 30: update my agent." Here the trouble is outdated knowledge and not a missing answer, so the task is to bring the agent's existing material up to date.

Her permission settings limit both jobs. The user of the Chatbase server chooses permissions resource by resource, and read-only access is an option, which would suit finding the gaps but not writing new Q&A. Delete and export both start switched off, so removing an obsolete knowledge source or exporting transcripts is unavailable under the default settings.